**Test again** and **Finish setup** are the two ways to retest Enterprise Frontier Safeguards (beta) customer-owned storage on Amazon S3 after you fix a setup problem. With the **Connect storage** dialog still open in the Claude Console, click **Test again**. With the dialog closed, go to **Storage destinations**, click **Finish setup**, and then click **Test setup**. Tell your Anthropic account team if the test fails once more.